# The Write tool in Claude Code and the read-before-overwrite rule

Write is the built-in Claude Code tool that puts a whole file on disk. It either creates a new file or replaces an existing one with the full content that Claude supplies. It refuses to overwrite some files that aren't encoded as UTF-8, and Shift-JIS text is one example.

Overwriting can come with a precondition: Claude must have read the existing file in the current conversation. Whether the precondition applies depends on the model and on the file.

**Claude Opus 4.6, Claude Haiku 4.5, and older models.** The read is always required. A Write aimed at an existing file that Claude hasn't read fails with an error.

**Other models.** An unread file can be overwritten when two conditions both hold: reading the file wouldn't need a permission prompt, and the Read tool is available. For a file outside your working directories, Claude might still have to read it first.

**Every model.** Certain files require the read regardless of the model. Jupyter notebooks belong to this group, and so do files that Claude has read only in part, where the result carried a `PARTIAL view` notice.

The Read tool isn't the only way to meet the requirement. Viewing the file with the Bash tool, which executes shell commands, can also satisfy it, under the same rules that govern the Edit tool.